A developer who wants one Claude API request to be ready for Excel, PowerPoint and PDF work does not have to pay tokens up front for three full sets of instructions. Until a capability is put to use, only its name and description take up space in the prompt; the complete instructions load at the point of use. The Claude Cookbook's October 14, 2025 tutorial calls this the big win of Skills, the beta feature whose Anthropic-managed packages include `xlsx`, `pptx` and `pdf`.